**We're about to try the payroll-prep skill from Anthropic's Small Business plugin, and I'm curious what it's meant to tell me once my hours are loaded. Is there a sample anywhere?**

There is. The skill's timesheet intake reference closes with a worked example about a sample company, Okonkwo Mechanical, for the week ending 3/15. Gusto was not connected, so the hours came from an uploaded shared sheet. The report reads:

> Reported: 5 people, 214 hours readable, 1 shift with no clock-out (Marcus, Thursday), 1 new hire to confirm hours for (Dee, started 3/12).

It covers four items: the headcount, the total readable hours, any shift missing a clock-out with the person and day named, and any mid-period new hire whose hours need confirming, with the start date.